**Copy the values, don't retype them**

One stray character is enough for Claude Platform to deny a Workload Identity Federation exchange, so compare the decoded token with your configuration literally. The issuer string in the JWT must be identical to the registered `issuer_url`, down to the trailing slash, port and scheme. The rule's `audience` must appear unchanged in the token, either as the value itself or as one element of an array. The claims being tested are `iss` and `aud`.